A `0` or `1` score on every rubric criterion is what an LLM judge is instructed to give a set of K-12 lesson materials. To get there, an evaluator obtains materials (the repository's own skills can produce a new set) and sends them to a language model along with the matching rubric CSVs and a judge prompt. This procedure needs some manual setup unless an eval harness is already running, according to the evals README of anthropics/k12-teacher-skills.